Three destruction notices reach a Custom UI app built on Zoom Windows Meeting SDK v6.7.2.26830, one each for a video container, a share render and an immersive container destroyed by the SDK. The app has to implement every one of them, since the Zoom plugin's Virtual Method Implementation Guide marks all three as always required:

```cpp
void onVideoContainerDestroyed(ICustomizedVideoContainer* pContainer) override;
void onShareRenderDestroyed(ICustomizedShareRender* pRender) override;
void onImmersiveContainerDestroyed() override;
```

These methods make up the interface named `ICustomizedUIMgrEvent`.